Moving reading-heavy work to a cheaper model is the second step in building a Claude Managed Agents (beta) multiagent session, after a roster of `{"type": "self"}` alone. The reason lies in what delegated research consists of: mainly searching, reading and extracting, which consumes many input tokens and asks for little hard reasoning. A small model takes over that bulk reading. The large model running the coordinator, the agent that delegates, is left to spend its tokens on planning, checking and synthesis.